The Python and Go SDK workers for self-hosted Claude Managed Agents (beta) need no additional binaries, because both extract archives with their standard libraries. The TypeScript SDK worker asks more of its host: `unzip` and `tar` on the `PATH`, plus Node.js 22 or later. All three still share the base requirement of a Linux or macOS host with `/bin/bash` at that exact path.